Bing Webmaster Tools by Markifact is a plugin in the Claude marketplace on claude.com. Its listing states the plugin's function in one line: "Manage and report on Bing Webmaster Tools in Claude." The management side covers actions such as submitting URLs and sitemaps, and the reporting side covers figures such as Bing clicks and impressions. The listing page has an "Add to Claude" link.